**I want a stricter rule for output from one specific tool. What fields tell me about tools in Inference hooks?**

Read `tool_name` on the `tool_result` block itself. Both `tool_use` and `tool_result` blocks carry it, so your AI security server can condition its verdict on tool identity without going back to the earlier call. It can be `null` when the name isn't known.

The `tool_use` block adds more. `input` holds the arguments the model passed to the tool. `tool_info` is an object saying who runs or provides the tool, and it appears only on a tool call frame, which organizations receive when **Validate tool calls** is on. On other frames `tool_info` is left out, and it is never `null`. Inference hooks require a Claude Enterprise organization.